A developer adapting a back-office assistant for a furniture retailer needs to know which set of instructions handles a request like "knock something off the sofas that aren't moving." In Anthropic's anthropics/commerce-agents repository, that work belongs to the pricing-promotions skill of the merchant agent, the agent a business's staff use to run the back office. The file is `merchant-agent/skills/pricing-promotions/SKILL.md`.

Its description lists five jobs: price changes within the store's guardrails, rate recommendations from demand or sell-through pace, promotions with scope, depth and dates, markdowns for stock or capacity that is not selling, and the margin preview before staging. The sofa request fits the markdown job. The description also marks two things the skill is not needed for: explaining why revenue moved, and writing promotional copy. A question about last month's sales dip or a request for banner text falls outside it.